An investment firm that wants Claude to reach its portfolio, accounting, performance and LP (limited partner) data can find a plugin for that purpose in the Claude marketplace. The plugin is called Hanover Park, and it links Claude to the user's own data in Hanover Park. Its listing presents this access as a way to run the firm in real time.